Suppose a company on Claude Enterprise relies on an in-house system, a proprietary tool outside the popular ones that Claude's pre-built connectors cover. Its developers can create the integration themselves in either of two forms. If they want an installable desktop extension, they build it with MCPB tooling. If they develop and deploy a Remote MCP (Model Context Protocol) server instead, the result is a custom connector for Claude.